**How to get a support AI Agent from website to live channel with the Quickchat AI plugin**

Quickchat AI is a plugin listed in the Claude marketplace. Its listing describes a path from an existing website to a live customer support AI Agent. The steps below follow that description.

**1. Connect and authenticate.** The first time you connect the plugin, you need a Quickchat account. Users who already have one sign in to Quickchat. Users who do not have one can create a free account at that point.

**2. Build the AI Agent.** The starting material is your website. The plugin builds a customer support AI Agent from it.

**3. Try it.** The plugin lets you try the AI Agent with a real customer question, for example one that a customer has already sent to your support team.

**4. Put it live.** According to the listing, the AI Agent can be put live on any of these seven channels:

- your own site
- WhatsApp
- Discord
- Telegram
- Instagram
- Slack
- email

The website appears twice in this process, in two different roles. In step 2 it is what the AI Agent is built from. In step 4 it is one of the places where the AI Agent can go live, alongside email and the five named platforms.